Priyanka maintains a Node tool server for her logistics team, written against the older TypeScript package for the Model Context Protocol (MCP). She wants to move it to the current release without editing every import by hand.

The Node/TypeScript MCP Server Implementation Guide (SDK v2), part of the mcp-builder skill in the anthropics/skills repository, describes the route. An existing `@modelcontextprotocol/sdk` server, which is v1, moves to v2 through the official codemod, an automated code-rewriting tool. Priyanka runs it at the package root:

```bash
npx @modelcontextprotocol/codemod@latest v1-to-v2 .
```

The command does not finish the job alone. The codemod marks places it could not rewrite safely, and the guide's next instruction is to fix what it marks. Migration therefore has two parts: the automated run from the package root, then manual repair of the flagged spots.